**If I turn location off in my privacy dashboard, Anthropic stops inferring where I am altogether, right?**

No, the dashboard setting is narrower than that. On Claude's consumer products, such as Free, Pro and Max, the privacy dashboard lets you disable the use of location data for enhancing product features like web search. Anthropic's other use stays on: it infers your country or region from your IP address and other signals to check compliance with its terms, prevent abuse and show features available in your region. That security and anti-abuse inference is mandatory and cannot be toggled off. If you use the mobile app or browser extension, Claude's location access there is managed at the device level.